Refused requests can still shrink the budget that a parent organization's other Compliance API jobs depend on. This happens on an endpoint with a tighter cap of its own, tracked per parent organization just as the shared 600-per-minute limit is. A call reaches that cap only after the shared limit has let it through, so even a call the cap blocks costs one shared request. The endpoint that behaves this way is Security posture.